**Request errors in Claude Code**

Request errors are the group of Claude Code runtime errors that concern the content of the request itself. Most of them originate at the API: Claude Code sends the request, the API rejects it, and the error comes back. A few never involve the API, because Claude Code produces them locally before any request is sent. `Prompt is too long`, which appears when the conversation plus attached files exceeds the model's context window, belongs to this group.